`anthropic.model_request` is the OpenTelemetry span to query for a compaction's model and token usage after migrating from the Claude API's OpenTelemetry beta. These spans sit beneath the `anthropic.compaction` span. A query written during the beta that took the model or the token usage from `anthropic.compaction` spans should be rewritten to take them from the `anthropic.model_request` spans underneath.